A software company's helpdesk tool shows Claude's combined guidance for a Slack channel and tries to colour each part by author. The developer splits the text at blank lines and pairs the pieces with the listed origins.

The Claude Tag API (beta, Claude Enterprise organizations only) doesn't support that pairing. Inherited `instructions` join each level's text with a blank line between, and `sources` lists the contributing levels broadest first. That list gives the order of the texts but marks no boundary where one level's text stops.

The reliable method is to fetch each level separately. Reading the channel with `include_inherited` at its default of `false` returns the channel's own stored text, and reading the workspace the same way returns the workspace's. For the instructions in the organization's Slack defaults, the developer looks in claude.ai.